A logistics dashboard lets Claude write a script that calls the company's shipment lookup function repeatedly. The developer returns one result, gets another lookup request instead of the script's output, and thinks the script never started.

With programmatic tool calling on the Claude API, the script is already running. The client `tool_use` block comes from code inside the `code_execution` tool rather than from Claude directly, and its `caller` field names the `code_execution` block that made the call. The code is paused, waiting for results.

Send a user message with only `tool_result` blocks, and also pass back the `id` from the response's `container` field. This resumes the paused execution rather than starting a deferred tool. The `code_execution` block's own result block arrives once the code completes, which can take more than one round of tool results, so a second lookup request is normal.